"Prompt evaluation" is the second module in the Claude Academy course "Claude with Google Cloud's Vertex AI". After an opening lesson that shares the module's name, it covers a typical eval (evaluation) workflow, generating test datasets and running the eval. Two grading lessons follow, one on model based grading and one on code based grading, and a quiz on prompt evaluation closes the module.